**Comparing networks in Windsor.ai for Social Media**

The Claude marketplace listing for the Windsor.ai for Social Media plugin names different post formats and management actions for each network. This table sets them side by side.

| Network | Post types the listing names | Management actions the listing names |
|---|---|---|
| Instagram | Reels, image, carousel and story posts | Reply to, hide or delete comments |
| Facebook Pages | Text and photo posts | None named |
| LinkedIn company pages | Text and photo posts | None named |
| Threads | Text and image posts | Answer replies |
| Google Business Profile | Local posts | Reply to Google reviews; update hours and listing details |

Instagram has four publishing formats, more than any other network in the list, and it is the one network where hiding and deleting are mentioned. Facebook Pages and LinkedIn company pages share an identical pair of formats, text and photo. For Threads the wording is text and image posts.

Google Business Profile, a business's listing on Google, differs from the rest because the plugin's role there extends past posting and responding. Besides publishing local posts and replying to reviews, the plugin can change the business's hours and its listing details, according to the marketplace description. The Facebook and LinkedIn support is stated in terms of Pages and company pages.